**Planning to move a JSON extraction job over to Claude Managed Agents. Can I bring my output schema along?**

Structured outputs won't be there: Claude Managed Agents doesn't support the feature. Structured outputs make Claude's responses follow a schema that you supply, and they cover both JSON outputs (`output_config.format`) and strict tool use (`strict: true`). The API that offers them is the Messages API, at `/v1/messages`.

On the Messages API you have a free choice of model, because structured outputs are available on all models. If the extraction job depends on responses that follow your schema, keep that step as a Messages API request.